**Decision guide: does the Mintlify connector fit your documentation task?**

The Mintlify connector, listed in the Claude marketplace, connects Mintlify to Claude. It is meant for keeping documentation accurate and current without the user leaving a conversation with Claude, and it carries the tagline "Search, read, and edit your documentation". The questions below compare a task with what the listing describes.

**Did a product change leave pages out of date?** The listing presents fixing outdated pages after a product change as one of the jobs that the connector suits.

**Has the documentation's structure fallen behind a growing product?** Reorganizing sections as a product grows is the second use that the listing names.

**Is there code that still needs documentation?** The third named use is drafting new content alongside the code it documents.

**Which tools does Claude get?** The connector provides 15 tools. Grouped here by the words in their names, they are:

- Five with "node" in the name: `list_nodes`, `create_node`, `update_node`, `move_node` and `delete_node`.
- Two with "page" in the name: `edit_page` and `write_page`.
- Two with "session" in the name: `get_session_state` and `discard_session`.
- One with "config" in the name: `update_config`.
- Five single-word names: `checkout`, `save`, `read`, `search` and `diff`.

A task that matches one of the three named uses falls within what the Mintlify listing says the connector suits.